Players of a mobile puzzle game file bug reports, and a Java worker sends Claude a session event asking for a roundup. The worker's author logs "start" and "done" lines around that step, but the step has no named entry in the studio's traces and no tie to the Claude call.

An application-owned OpenTelemetry span around the Anthropic Java SDK call replaces those log lines. The code starts the span, makes it current for the length of a try-with-resources block, and ends it in `finally`:

```java
Span span = tracer.spanBuilder("summarize_issues").startSpan();
try (Scope scope = span.makeCurrent()) {
    // send the session event here
} finally {
    span.end();
}
```

`tracer` is the application's own OpenTelemetry tracer. With the call placed inside the block, `summarize_issues` contains the SDK span, and the SDK span contains the API span.